Near the end of a design campaign, a lab manager wants to know what will be copied to her working folder and what will be left behind on the cluster. The last of the Binder Gauntlet cluster rules, in Anthropic's anthropics/life-sciences repository, covers both. The Claude Code session pulls back tables and selected models, not whole prediction folders, and keeps `designs.csv` and `report.md` current in the working folder. At the finish nothing is left running. The session removes this run's utility pod, the small sleeping pod that gives `kubectl cp` and `kubectl exec` somewhere to land, by its name. The work volume is treated differently: it stays until she has copied what she needs, and the session removes it, by name, only when she says so.